Hill-climb objectives for a Claude-powered app come in four kinds. Hill-climbing means running a fixed eval, changing the app and running the eval again, and the headline metric is the eval's main quality score. The loop can raise that metric, which is the recommended choice for a new eval whose score has obvious room. It can cut cost per request or cut latency, and in both cases the headline metric is held within noise of baseline. Finally, it can move the app to another model and recover the headline metric there.